**Isn't the advisor's prompt cached automatically?**

*My conversation consults the advisor model many times through the Claude API advisor tool. I assumed repeat calls reuse a cache by default.*

They don't. With the advisor tool (beta), omitting `caching` from the tool definition means the advisor's prompt is not cached. You opt in like this:

```json
{
  "type": "advisor_20260301",
  "name": "advisor",
  "model": "claude-opus-5-6",
  "caching": {"type": "ephemeral", "ttl": "1h"}
}
```

Once the field is set, every advisor call writes a cache entry at the TTL (time to live) you chose, one hour here. Later advisor calls in the conversation then read the stable prefix, the opening part of the prompt that hasn't changed. The other permitted TTL is `"5m"`, which is the default.